**Scenario: a computer-use agent on Google Cloud Vertex AI**

An agent on Vertex AI runs Claude Opus 5.5, declares a `computer_20251124` tool, and drops old screenshots from its history. The team wants to measure preserved-thinking breaks, meaning replayed `thinking` blocks invalidated by edits to the earlier conversation, ahead of a move to Claude Fable 5.2.

**Which model to measure on.** Not Claude Fable 5.2. Off Amazon Bedrock, that tool version returns a 400 there, and no conversion of a captured request gets around it. An advisor other than `claude-fable-5-2` or `claude-mythos-5-2` would hit the same wall. Claude Opus 5.5 runs the check, so the measurement stays on it.

**Whether production sees errors.** The agent leaves `prefix_mismatch_behavior` unset. On Vertex AI and Bedrock, for Claude Opus 5.5, Claude Fable 5.1, Claude Sonnet 5.5 and Claude Haiku 5.5, the answer turns on a date: accounts and projects that began using Claude there on or after August 31, 2026 get the 400. This project started earlier, so it might or might not.

**Probing for an answer.** Through the project's own Vertex AI client, the team sends Claude Opus 5.5 one of its own conversations with an early turn edited and a thinking block after the edit, including the `thinking-binding-controls-2026-08-01` beta and omitting the field. They send the unedited history as a control and read the result:

- 400 on the edited request but not the control: the error was returned.
- `thinking_mismatch_allowed` entries: no error was returned.
- An empty array: nothing is established.